Hannah's pull request for a checkout fix still shows an approving review from Claude, yet the checks list says it needs action from a person. She can't see why an approved change would be waiting on her.

The title on her **Claude Approvals** check explains it: **Claude's approval still stands; dismiss it**. Claude Approvals shows this title when GitHub didn't let Approvals dismiss Claude's review. The review remains in place, and Approvals now waits for a person to remove it.

Hannah has two options. She can dismiss Claude's review herself on GitHub, or she can ask someone who may dismiss reviews on that branch to do it. Outside observe mode, GitHub lists the check among its pending checks, marked **Action required**, while it carries this title.